**Naming things: does only the vault get a readable label in Claude Managed Agents, or can each stored login have one too? PHP SDK.**

Both can. A vault, the container for MCP server credentials in the Managed Agents beta, takes a `displayName`, and so does each credential inside it. One natural scheme names the vault after the person and the credential after the service, so the vault is `'Alice'` and her Slack credential is `"Alice's Slack"`.

```php
$vault = $client->beta->vaults->create(displayName: 'Alice');

$credential = $client->beta->vaults->credentials->create(
    vaultID: $vault->id,
    displayName: "Alice's Slack",
    auth: $auth, // 'type' => 'mcp_oauth', tokens, etc.
);
```